Marisol runs a small bakery and wants some kind of system to track wholesale orders from cafés. She has half decided to have Claude write her an app, but she wonders whether she needs a new app at all.

KitScout, a plugin listed on the Claude Marketplace at claude.com/marketplace/plugins/kitscout, is aimed at that moment. According to its listing, before a user builds something new, KitScout researches first and weighs every route, and one of those routes is not building at all. The listing also says it asks only what the user alone knows, which in Marisol's case would be details of her own business. The listing opens with the line "Let AI look beyond the question." To try it, she would open the listing page and choose Add to Claude.